**How much more expensive are agent teams in Claude Code than a normal session?**

Expect roughly 7x the tokens of a standard session when the teammates run in plan mode, the mode in which Claude explores and proposes an approach before implementing. An agent team spawns several Claude Code instances, and the multiplier comes from that structure: every teammate is a separate Claude instance that keeps a context window of its own.

To limit how many tokens each teammate uses, give the team tasks that are small and self-contained.